**Planning a feature that feeds about 600k tokens into one request. An old tutorial says to use Claude Sonnet 4 plus a beta header. Still valid?**

No. On April 30, 2026, Anthropic retired the 1M token context window beta, `context-1m-2025-08-07`, for Claude Sonnet 4.5 and Claude Sonnet 4. The header stopped having any effect on those two models, and requests exceeding the standard 200k-token context window returned an error. A 600k-token request is well past that limit.

The migration path given for a 1M context window was Claude Sonnet 4.6 or Claude Opus 4.6. Both include the 1M window at standard pricing with no beta header required, so after switching to either model you can leave the tutorial's header out.